`payroll-prep`, a skill in Anthropic's Small Business plugin, requires Gusto or QuickBooks Payroll for its connected path. It can optionally use a ledger (accounting connector) that has a write path, for the journal post. With no connectors it turns a timesheet upload into a validated run sheet. Another skill, `inventory-planner`, requires Shopify or Square when running connected and otherwise works from a sales and stock CSV.